**I've always believed the Anthropic SDK loads the identity token once, when the client is constructed. Is a long-running pod stuck with its first JWT?**

No, the read happens again on every Workload Identity Federation exchange, meaning each time the SDK trades your identity provider's JWT for an Anthropic access token. Whatever is in `ANTHROPIC_IDENTITY_TOKEN_FILE` at that moment gets presented, so rotated projected tokens are picked up automatically. Kubernetes service-account tokens, for example, rotate well before their `exp` time.

One condition matters. By default, a token with a `jti` claim can be exchanged only once, so the file must already contain a new token whenever a refresh runs. A refresh that finds the same JWT as last time fails with `jti_reused`.